**All my Claude Code mods vanished at once and the transcript says something about a worker crashing 3 times. What happened?**

You're seeing `hooks: mods that run in the hooks worker are off for this session: it crashed 3 times`. Installed mods share one worker thread, called the hooks worker. It stopped three times, and Claude Code couldn't pin those stops on any single mod. Its response was to unload every mod that isn't built in, and that includes mods your organization installs. This line shows up in the transcript of every interactive session, so you don't need a debug log to see it. To bring the mods back, run `/reload-plugins` at the Claude Code prompt.